**Guessing at the thread parameter**

*Can I just add something thread-like to my Claude API request and see what the errors tell me?*

Don't build it by trial and error. Message threads are requested through the `thread` field, and it should follow the documented request shapes. Several things come with it that guessing won't reveal up front: a thread holds some request fields fixed, certain features are unsupported inside one, and threads have errors of their own. An SDK helper exists as well, so look at it before writing your own handling. Read the data retention terms too. Accepting them is your decision, and it should be made before you start using threads.